# The AuthServiceEventListener template for the Zoom Windows Meeting SDK

An application that uses the Zoom Meeting SDK on Windows receives authentication events through a class derived from `IAuthServiceEvent`. The virtual method guide in the partner-built Zoom plugin (`anthropics/knowledge-work-plugins`) supplies a header for such a class:

```cpp
#pragma once
#include <windows.h>
#include <cstdint>
#include <auth_service_interface.h>
#include <iostream>

using namespace ZOOM_SDK_NAMESPACE;

class AuthServiceEventListener : public IAuthServiceEvent {
public:
    AuthServiceEventListener(void (*onComplete)());

    void onAuthenticationReturn(AuthResult ret) override;
    void onLoginReturnWithReason(LOGINSTATUS ret, IAccountInfo* info, LoginFailReason reason) override;
    void onLogout() override;
    void onZoomIdentityExpired() override;
    void onZoomAuthIdentityExpired() override;
#if defined(WIN32)
    void onNotificationServiceStatus(SDKNotificationServiceStatus status, SDKNotificationServiceError error) override;
#endif

private:
    void (*onAuthComplete)();
};
```

`AuthServiceEventListener.h` opens with `#pragma once`, brings in four headers beginning with `<windows.h>` and ending with `<iostream>`, and adopts `ZOOM_SDK_NAMESPACE` before the class definition.

All 6 required methods are declared with `override`. The sixth, `onNotificationServiceStatus`, is Windows-only, and the template guards it with `#if defined(WIN32)` and `#endif` in the .cpp file as well as here. If the compiler reports error C2259 and names that method as abstract, the guide's remedy is to add it to both files inside those guards, with `override` on the header declaration. Its body may stay empty when the app doesn't need the callback.

The constructor accepts `onComplete`, a pointer to a function with no parameters and no return value, and keeps it in the private member `onAuthComplete`. In the .cpp file, `onAuthenticationReturn` invokes that pointer only if `ret` equals `AUTHRET_SUCCESS` and the pointer is non-null. Any other result leads to a log line reporting the failure together with the value of `ret`.